**Q: I'm mid-session in Claude Code inside a container and can't find a way to switch to `bypassPermissions`. I thought permission modes could be changed at any time?**

You can change a running session's permission mode, but `bypassPermissions` is a special case: you can't enter it from a session you started without it enabled. It has to be enabled at launch, either with the setting `permissions.defaultMode: "bypassPermissions"` or with a flag:

```bash
claude --permission-mode bypassPermissions
```

The `--dangerously-skip-permissions` flag is equivalent. Since this mode disables most prompts and safety checks, keep it to isolated environments such as containers, VMs, or dev containers without internet access.